`statistical-analysis`, `data-validation` and `interactive-dashboard-builder` are skills included in the Data Analyst plugin in Anthropic's anthropics/knowledge-work-plugins repository. The `statistical-analysis` skill covers descriptive statistics, trend analysis, outlier detection and hypothesis testing. The `data-validation` skill covers pre-delivery QA, sanity checks and documentation standards. The `interactive-dashboard-builder` skill covers HTML/JS dashboard construction with Chart.js, filters and styling.